GitLab is a DevSecOps platform, meaning one that covers software development, deployment and security together, and Anthropic's customer story on the company calls it "the most comprehensive DevSecOps platform." The platform helps companies manage the entire software development lifecycle. GitLab uses Claude, Anthropic's family of AI models, to drive AI-powered features across its software development, deployment and security platform.